A pet boarding service signs staff in at one web address and exchanges sign-in codes for tokens at a different internal address. The form in claude.ai refuses the internal one every time the Owner pastes it.

The form is the Tunnel OAuth configuration for an MCP tunnel in Claude Enterprise. Its **Token endpoint** field accepts only two kinds of URL:

* A URL under `tunnel.anthropic.com`.
* A URL on the origin of the **Authorization endpoint**, the sign-in URL that members' browsers reach.

The internal address is neither, so it's rejected. To send the token exchange through the tunnel, route the authorization server through it and enter the route's tunnel hostname in **Token endpoint** and in any **Registration endpoint**. Members have to connect again after that change.